**Q: Our support queue balloons at certain times of year. Has Intercom's Fin helped anyone with that kind of seasonal spike?**

Fundrise, a real estate investment platform, is the example in Anthropic's case study on Intercom. During seasonal support spikes, Fin, Intercom's Claude-powered AI agent, helped reduce Fundrise's case volume by nearly 50% year-over-year. The case study also reports that within three months of implementing Fin, Fundrise automated over 50% of its total support volume while maintaining a 95% response accuracy rate. With routine inquiries handled, Fundrise's Investor Relations team could focus on complex investment strategy questions rather than password resets or account statement queries.